The log line `Secret {namespace}/{name} records key {key}` confirms that an environment key needs replacing in self-hosted Claude Managed Agents on Kubernetes. To look for it, rerun the server's `helm upgrade` and read the environment Job's log in a second terminal while Helm waits:

```bash
kubectl -n cma-server logs job/$server-environment-<environment-name>
```

Here `$server` holds the server Deployment's name, and `environments` in the server values file supplies the environment name. If the line appears, run `kubectl -n <namespace> delete secret <name>`. One more `helm upgrade` recreates the Secret with a new environment key. A different error means that you keep the Secret and fix that error.